# Which AI Fluency Course Fits a pK–12 Educator?

Three related AI Fluency courses can come up for a teacher or school staff member. The choice depends on whether the goal is to learn or to teach others.

**"I want to lead AI fluency training for my colleagues."** Choose AI Fluency for pK-12 Train the Trainer on Claude Academy. It exists to prepare pK–12 educators to train other educators, so that the people inside a school or district can lead this transition in their own way. By the end, a participant should be able to do three things:

- see how the Train the Trainer kit connects to AI Fluency for pK-12 Educators;
- understand why educator voice belongs at the center of AI decisions;
- know what the kit holds and how to use it to run a session of their own.

**"I want to lead a workshop, but I haven't practiced the 4D Framework yet."** Start with AI Fluency for pK–12 Educators. The Train the Trainer course builds on it and reshapes it for facilitators, and completing it before facilitating is recommended. That order lets a future trainer gain personal fluency with the framework ahead of leading others through it.

**"I want to understand the foundations more deeply."** Add AI Fluency: Framework & Foundations. Participants in the Train the Trainer course may take it for that deeper grounding, and it is offered as an option.

**"I have limited time" or "I need a badge."** AI Fluency for pK-12 Train the Trainer takes 45 minutes, which suits a tight schedule. Anyone who expects a completion badge from it should know in advance that this course awards none.